**Three block types cover an entire local transcript**

Whether a call went to an MCP server or to one of most server tools, the Compliance API presents it in the same two shapes in a Claude Enterprise local session transcript. Blocks of any other kind are not reproduced; a placeholder of the form `[<block type> content not shown]`, such as `[image content not shown]`, takes their place. As a result, a message's content uses only `text`, `tool_use` and `tool_result`. The last of these carries its output as a `content` array of `text` entries, along with `tool_use_id`, `name`, `is_error` and `truncated`.